**Q: MongoDB Atlas plugin for Claude: read-only, yes?**

It is not read-only. The Claude marketplace listing for the MongoDB Atlas plugin describes a "Query and manage data" feature that includes both reads and writes. On the reading side, the plugin runs finds, aggregations and counts. On the writing side, it inserts, updates or deletes documents. It can also add structure to a database by creating collections and indexes. A user who connects the plugin can therefore change or remove documents through Claude as well as look them up.